# Code review: a nightly plugin backup in Python

This function downloads plugin archives through the Claude Enterprise Plugins API using the Python SDK. It runs nightly over every known plugin and version, including member-owned plugins.

```python
def backup(client, plugin_id, plugin_name, version_id):
    with client.organization.plugins.versions.with_streaming_response.download(
        version_id,
        plugin_id=plugin_id,
    ) as response:
        response.stream_to_file(f"{plugin_name}.zip")
```

**The call is correct.** Opening `with_streaming_response.download` as a context manager, with the version ID first and `plugin_id` by keyword, and then calling `stream_to_file` is the right shape.

**The file name loses data.** Every version of a plugin lands on the same path. Switching to the `Content-Disposition` name would not fix this, since that name comes from the plugin's name and is not unique. Use both IDs.

**The job repeats work.** A version's files are fixed, so fetching them each night gains nothing, and each download counts toward the limit on read requests. There is a second effect for member-owned plugins: each repeat can add a `claude_plugin_archive_accessed` event to the Compliance API Activity Feed, identifying this key as `api_actor` along with the plugin, marketplace, version and owning member, by ID only.

```python
import os
import zipfile

def backup(client, plugin_id, version_id):
    path = f"{plugin_id}_{version_id}.zip"
    if os.path.exists(path) and zipfile.is_zipfile(path):
        return
    with client.organization.plugins.versions.with_streaming_response.download(
        version_id,
        plugin_id=plugin_id,
    ) as response:
        response.stream_to_file(path)
```

**Requested change in the caller.** List a plugin's versions when its `served_version_id` or `latest_version_id` is one the job has not seen, and pass the missing versions to `backup`.